`claude-fable-5` is the model ID for Claude Fable 5 on five of the seven platforms that offer this legacy model: the Claude API, Microsoft Foundry, Claude Platform on AWS, Claude Models on Google Cloud (Google managed) and Claude Models on Google Cloud (Anthropic managed). The two Amazon Bedrock offerings add a prefix to it.

```
Amazon Bedrock:                    anthropic.claude-fable-5
Amazon Bedrock (bedrock-runtime):  global.anthropic.claude-fable-5
```

Claude Platform on AWS is listed separately from Amazon Bedrock and takes the ID with no prefix.